**`snapshot` in `system_prompt` (Claude Agent SDK for Python)**

`snapshot` is a key in the `{"type": "preset", ...}` or `{"type": "custom", ...}` dict passed as `system_prompt`. Set to `False`, it makes Claude Code rebuild the system prompt on every request rather than reuse the one recorded on the session's first request.

```python
options = ClaudeAgentOptions(
    system_prompt={"type": "custom", "prompt": "You are a release bot.", "snapshot": False}
)
```

It requires Claude Code CLI 2.1.257 or later. Before 2.1.265, a session with an `append` or custom prompt recorded it only when `snapshot` was True.